**We run Claude through Claude Platform on AWS and I'd like our vaults, skills and memory stores in code. How much of that does Anthropic's Terraform provider cover there?**

All three are covered. On Claude Platform on AWS, you can use these resources and any data sources they have:

- **Managed Agents:** `anthropic_beta_agent`, `anthropic_beta_environment`, `anthropic_beta_vault`, `anthropic_beta_vault_credential`, `anthropic_skill`, `anthropic_beta_memory_store` and `anthropic_beta_memory`
- **Organization:** `anthropic_workspace`, `anthropic_external_key` and `anthropic_telemetry_destination`

Five more types are also usable on that platform: `anthropic_beta_skill`, `anthropic_beta_telemetry_destination`, `anthropic_beta_workspace`, `anthropic_compliance_settings` and the `anthropic_models` data source.

Each type with `beta_` in its name calls a beta API. Check any existing configuration against these names before you move it to AWS, because `anthropic_beta_deployment`, for example, isn't among them.